Three things worry Mei-Ling about the freight-quoting agent she is planning. Her rate database runs on an office server with no route from the internet, carriers send their tariffs as PDFs and spreadsheets, and she wants the agent to remember which quotes she accepted before.

The interview guide of the launch-your-agent skill assigns each of these to a different part of Claude Managed Agents. An internal-only service not reachable from the internet maps to an MCP tunnel. That feature is in research preview, so the skill tells Claude to flag it as an option and not to promise it.

Knowledge that should accumulate across runs, such as preferences, past decisions and what worked, maps to a memory store. Inputs that need heavy parsing libraries, including PDFs, spreadsheets or specific SDKs, map to the environment's `packages` setting, which installs through pip, npm, apt and similar tools.